One connector that runs on the user's computer makes up the entire listed contents of a Claude Marketplace plugin for reaching Spanner data in natural language. Someone checking what gets added to Claude, and where it runs, will find exactly that one item with its local label. Both the connector and the plugin that contains it are called Spanner.